A calendar assistant streams its replies and builds each tool call on screen as it arrives. One stream stops partway through a call that books a room, and then a different block turns up at the position that the call had occupied. The client's parser flags a duplicate.

Both events are normal when a request uses server-side fallback and enables Resumable Messages, a Claude API beta with the header `resumption-2026-10-08`. A refusal inside a tool call can fall back to the backup model. In a stream, the client leaves out any block that closes with `incomplete: true`, and the `fallback` block then takes that block's `index`.

The parser should drop the unfinished booking call, remove it from the display, and accept the `fallback` block in the same slot. Complete blocks from the model that refused stay in `content`.